Model, token limit, opening message and iteration cap all travel in one struct when Go code starts an automatic tool loop with Claude Opus 5.6 on the Claude API. The first three sit in the nested `BetaMessageNewParams`, and `MaxIterations` sits beside it. The tools, such as a previously defined `getWeather`, are passed separately as a slice to the beta method `client.Beta.Messages.NewToolRunner`.

```go
params := anthropic.BetaToolRunnerParams{
	BetaMessageNewParams: anthropic.BetaMessageNewParams{
		Model:     anthropic.ModelClaudeOpus5_6,
		MaxTokens: 1024,
		Messages: []anthropic.BetaMessageParam{
			anthropic.NewBetaUserMessage(anthropic.NewBetaTextBlock("How warm is Boston?")),
		},
	},
	MaxIterations: 10,
}
runner := client.Beta.Messages.NewToolRunner([]anthropic.BetaTool{getWeather}, params)
```